"Ship your first Managed Agent", a Code with Claude session on Anthropic's Managed Agents platform, names three things that participants will leave with. The first is a running agent, the incident investigator built during the session. The second is the mental model for the server-side loop. The third is a roadmap to production features, with subagents, vaults and memory given as examples.